Casual reviews, creator selfies and service explainers need no edited images in QuickDesign's UGC video pipeline. One reference image anchors all segments at the same angle, and the voice stays consistent because `--reference-audio` carries the first segment's audio into segments 2..N. Variety comes from a separate action beat in each prompt and from the shifts in gesture, gaze and micro-pose that Seedance 2.0 produces, which the QuickDesign skill finds sufficient for intentional-feeling cuts. This default style is called plain talking-head UGC.